**Q: If the Commit Commands plugin stages changes automatically, what about files like my .env? Does it have any safeguard?**

Its listing says it does. The Claude marketplace page for Commit Commands, a plugin that automates committing, pushing and creating pull requests in git, names "protection against accidentally committing sensitive files like .env" as one of the key features. The `.env` file is given as an example of a sensitive file. This matters for a command such as `/commit`, which stages changes automatically before creating the commit. The listing places this protection alongside change analysis, commit message generation and pull request descriptions.